A hook in Claude Code can finish cleanly, block, fail without blocking, or be cancelled partway, and the beta OpenTelemetry traces count each result separately. Blocking decisions are tallied in `num_blocking`, failures that didn't block in `num_non_blocking_error`, cancellations in `num_cancelled`, and successful completions in `num_success`. All four sit on the `claude_code.hook` span. Seeing the hook configuration as JSON takes one more step: set `OTEL_LOG_TOOL_DETAILS`, which adds `hook_definitions`. None of this is exported unless detailed beta tracing is active through `ENABLE_BETA_TRACING_DETAILED=1` and `BETA_TRACING_ENDPOINT`. That mode is for debugging only, and interactive CLI sessions must belong to an allowlisted organization.